Writing a quiz generator for a language-learning app, a developer has two sample questions in the prompt and isn't sure whether that is enough or whether the two are too alike. Including sample outputs in a prompt is called few-shot prompting, and with current Claude models (Claude 4.6 and later models and Claude Haiku 4.5) the recommended number for best results is 3–5 examples.

Claude can help get there. You can ask it to evaluate your examples for relevance and diversity, or to generate additional ones based on your initial set:

```text
Here are two sample quiz questions for my Spanish-learning app. Evaluate them for relevance and diversity, then write three more based on them.
```

The developer reviews the three new questions and adds them to the original two, which brings the prompt to five examples.